**A Terraform-managed deployment stopped and apply doesn't restart it**

Some run failures can't be solved by trying again, for instance a vault or environment that has been deleted or archived. After one of these, the API pauses the Claude Managed Agents deployment, and the Anthropic Terraform provider leaves it paused. Recovery has two steps in order: correct the underlying problem, then unpause the deployment yourself. To diagnose it, check the `anthropic_beta_deployment` resource, where the read-only `status` reads `paused` and `paused_reason` explains why.